To rewrite or rename a memory that already exists in a Managed Agents memory store on Amazon Bedrock, send a POST request addressed to that specific memory. The host is `https://bedrock.$AWS_REGION.amazonaws.com`, and the route contains the store's ID and the memory's ID: `/anthropic/v1/memory_stores/{memory_store_id}/memories/{memory_id}`. New text, a new location, or both may go in the JSON body:

```json
{"content": "Release moved to Friday.", "path": "/project/schedule.md"}
```

This beta operation of the Claude API is called Update a Memory.